# Configuration review: telemetry keys for Claude Desktop on 3P

An administrator proposed these values for the OpenTelemetry export of Claude Desktop on third-party (3P). The stated goals were to drop both user attributes from the dashboards, capture tool output, and report costs per client.

| Key | Proposed value |
| - | - |
| `endUserAttribution` | `false` |
| `otlpResourceAttributes` | `{"enduser.id": "design-team"}` |
| `otlpContentCapture` | `["toolDetails", "rawApiBodies"]` |

**`endUserAttribution`.** This handles only one of the two identity attributes. It removes the signed-in `enduser.id` identity from the export and also from the app. `process.owner`, the operating-system login name, is outside the key's control and is always present. A static `process.owner` in `otlpResourceAttributes` would replace the login name with a fixed value.

**`otlpResourceAttributes`.** The static `enduser.id` takes precedence over the signed-in identity and is still sent when `endUserAttribution` is `false`. Records will show `design-team`. Delete the entry if `enduser.id` should be absent.

**`otlpContentCapture`.** `toolDetails` captures tool input arguments, such as a web-search query string. Tool output is the `toolContent` category, which requires traces and stops at the content length limit. `rawApiBodies` adds inference request and response bodies up to that limit, and Claude Code always redacts Claude's extended-thinking content in them. If response text is wanted, `assistantResponses` captures it up to the same limit, and the fifth category, `userPrompts`, covers user messages. All captured content goes only to the configured `otlpEndpoint` and never to Anthropic.

**Per-client costs.** None of the proposed keys produces them. Attributes can be added through `otlpResourceAttributes` or through tags that users fill in, and tags are the way to see costs by a label that you define, such as a client.